The `gateway` provider in self-hosted Claude Managed Agents doesn't accept every setting that a server might carry over from another provider. `inference.model_fallback` is one that it rejects, and it is only an example. Order matters during the move: remove all such settings first, and then switch to `gateway`. If any remain, the server won't start. This switch is a required step when a server on another provider needs streaming turned off.